Contextualized chunk embedding models are a Voyage AI by MongoDB family with two members: `voyage-context-4` and its previous generation, `voyage-context-3`. They output vectors at the chunk level, one piece of a document at a time, and those vectors capture the full document's context with no manual metadata augmentation. The method to call is `contextualized_embed()`, not `embed()`. Because Anthropic has no embedding model, they are a third-party option for retrieval in Claude applications.